The Remove a Telemetry Destination Workspace endpoint can be called on the Claude API with curl. The command sends a `DELETE` to `api.anthropic.com` and takes one workspace off a telemetry destination's workspace list:

```bash
curl https://api.anthropic.com/v1/organizations/telemetry_destinations/$DESTINATION_ID/workspaces/$WORKSPACE_ID \
    -X DELETE \
    -H 'anthropic-version: 2026-10-21' \
    -H "Authorization: Bearer $ANTHROPIC_API_KEY"
```

`$DESTINATION_ID` holds the destination's `tdst_...` ID, `$WORKSPACE_ID` holds the workspace's `wrkspc_...` ID, and `$ANTHROPIC_API_KEY` is sent as a Bearer token in the `Authorization` header.